`betaTool()` is the Claude TypeScript SDK helper for a tool described with JSON Schema. The beta tool runner (`client.beta.messages.toolRunner`), which executes tool calls for you, does not validate a `betaTool()` input at runtime. Validation therefore belongs inside the tool's `run` function, which should check for missing or mistyped fields before using them. This differs from `betaZodTool`, whose inputs the runner checks against a Zod schema before `run` is called.